The "this session isn't eligible" notice in Claude Code's auto mode appears when the server's checks on actions aren't reaching the session and Claude Code makes its own classifier requests instead. Its most common cause is an LLM gateway or proxy that sits between Claude Code and the API. If Claude Code is able to identify that gateway, the notice includes its name.